**Q: Machine-wide firewall filters sound invasive. Will I need to log out after installing Anthropic Sandbox Runtime (srt) on Windows, and will my own network access change?**

No on both counts. The `windows-install` step requires no logout. It does install its Windows Filtering Platform (WFP) filters machine-wide, but they key on the SID (security identifier) of `srt-sandbox`, the dedicated local account that sandboxed commands run under. Your own network, the machine's services and every other principal on the computer are therefore unaffected.

Once the install finishes, the `srt` CLI and `SandboxManager.initialize()` work as they do on other platforms. Windows support in srt is alpha.